**One argument of my Claude tool has only a couple of legal values. Is there a proper way to write a dropdown-style choice in the schema?**

Yes: JSON Schema's `enum` keyword, which lists the allowed values for a property. In Claude API tool definitions, any parameter with a fixed set of values should be declared this way. A `get_weather` tool that reports temperature in one of two scales would define its `unit` property inside `input_schema.properties` like so:

```json
"unit": {
  "type": "string",
  "enum": ["celsius", "fahrenheit"],
  "description": "Temperature unit"
}
```

The property keeps its `type` and its own `description`, and `enum` adds the closed list of choices. For your tool, replace `celsius` and `fahrenheit` with the values that your argument accepts.